An async tool call on the Claude Messages API, meaning a call first answered with `status: "running"`, can outlast Claude's turn. Claude may have something to tell the user, say it, and call no tool, although the slow work is unfinished. This is normal behavior and doesn't end the work. When the tool finishes, the application sends its result in a new `user` message, as a `tool_result` block for the original call.